**How should design generation be paced in canva-creator so Canva doesn't throttle it?**

The canva-creator skill in Anthropic's small-business plugin recommends working one calendar row at a time. Claude fires that row's 3 candidate designs in parallel, pauses 30 seconds, moves to row 2, pauses another 30 seconds, and continues that way through the remaining rows. The skill's example puts the resulting pace at about 12 designs per minute and describes it as well under the quota. The limit in question, as the skill's gotchas file states it, is 100 requests per minute per token. The pattern it warns against is launching every row's candidates at once, such as 4 candidates across 8 rows in parallel.